Logging in to Claude relies on either Google credentials or a link sent by email. Any password typed during a Google login belongs to the Google account, not to Claude. A user searching for a way to set a separate password won't find one, because it is currently not possible to create a dedicated password for a Claude account.